Signing up for Claude Platform on AWS can pause at two points, and each needs a single click. After the setup link is opened, the browser may report "Signed in as a different account"; reauthentication with the entered email address happens through **Log out and continue**. Earlier, on the first submit, IAM enablement may not have taken effect yet, which produces the banner "Sign-up failed: Failed to enable OutboundWebIdentityFederation". The button to press again in that case is **Continue**.